**Two-phase pricing**

Two-phase pricing sets the cost of a measured latency search, an eval-based comparison of many speed changes on a Claude API workload. It begins by fetching the current Models Overview and Pricing documentation. In phase one nothing has run, so token counts from the logs or the code yield a range that is labeled an estimate. Phase two follows the baseline run of the current setup: the baseline is priced from its measured cost per request, and each other configuration (a combination of model, effort and thinking) from an acceptance check of about twenty requests spread over the task types.